A grant-writing assistant serves a museum network through a Claude Platform linked workspace, one tied to that customer's user profile. The museums now hold their own bucket and key, and the developer needs a runbook for connecting them to the live workspace.

Provided the workspace is not on Legacy zero data retention (Legacy ZDR), Enterprise Frontier Safeguards (EFS) is turned on with the Admin API and a credential that can attach storage:

1. Check what turning on EFS changes and, because this workspace carries traffic, when and where Access Transparency turns on.
2. In one request, attach the bucket and turn off Anthropic Human Review, setting `transcripts_storage` to the same bucket as `safeguards_storage`. A `baa_confirmation_required` response means creating a new linked workspace in the Claude Console instead.
3. Attach the key, in that request or a later one.

No request, including a test, goes through the workspace until the key is attached.